The Agent SDK workshop (anthropics/agent-sdk-workshop) answers its "meta-question", which agent is best to build, with three criteria. First, a human currently does the job, so you know what good output looks like. Second, the data exists in a doc, a database or an API, somewhere the tools can reach. Third, there is a judgment call: the agent has to weigh evidence and decide something, not just retrieve. The workshop's advice for an idea that hits all three is to build it.